**Worked example: running background agents across a Claude Code update**

A developer uses Claude Code, Anthropic's agentic coding tool, with several background agents, and watches them in the agents view opened by `claude agents`. Her installed version already includes the changes from 2.1.203 through 2.1.206.

Her login is close to expiring, and Claude Code warns her. That warning arrived in 2.1.203 so that users can re-authenticate before background sessions are interrupted. She signs in again.

One session is in auto mode, a permission mode, and reaches an `rm -rf` on a variable that can't be resolved from context. Since 2.1.205 auto mode asks before running such a command, so the decision comes to her. A rule from the same release blocks tampering with session transcript files. When a background task sends a notification, the text states that no human input has occurred, another 2.1.205 change that keeps fabricated in-transcript approvals from being acted on.

An update then downloads. The auto-updater writes the binary to disk as a stream, and moving to that method in 2.1.205 reduced the updater's peak memory by roughly 400 MB compared with buffering in memory. An earlier saving came in 2.1.203, when lazy loading of a large bundled dependency took about 7 MB off both binary size and startup memory.

Right after the update, her background agents upgrade to the new version in the background. Before 2.1.206, she would have waited through a slow stale-session upgrade on attaching.

Finally she selects a completed session and presses Ctrl+X. As of 2.1.206, that removes the session permanently.